**Serving your tools from the sandbox you host**

When you host the sandbox for a Claude Managed Agents (beta) session yourself, custom tools can be served from that sandbox. One use is a tool that acts as a wrapper around an MCP server running within your own network, so the agent gets at that server's functionality through a custom tool call. The option is for sessions in a self-hosted sandbox, and the component that serves the tools is the environment worker.